A freelancer building a virtual yoga studio sets up the message panel as soon as the page loads, before the student has entered the class. Messaging doesn't work, and he can't see why.

The cause is the order of the calls. In the Zoom Video SDK for Web, the ChatClient, which is the object used to send messages and read chat history, has to be obtained after joining a session. The chat guide in the partner-built Zoom plugin (anthropics/knowledge-work-plugins repository) lists this first among its key points: "`client.getChatClient()` only works after `join()`".

The fix is to move this line so that it runs after `join()`:

```javascript
// Get chat client after joining session
const chatClient = client.getChatClient();
```

The plugin's React `Chat` component calls `client.getChatClient()` in its body, so the same rule applies there: the client passed to it should already have joined the session.